Priya had just joined a small investment team and was already using Claude for drafting notes. Her manager asked whether there was a ready-made add-on for equity analysis, so that the team would not have to describe each valuation task from scratch. Browsing the Claude marketplace, she found Daloopa, a plugin listed at claude.com/marketplace/plugins/daloopa. Its listing describes it as "Financial analysis skills powered by Daloopa's institutional-grade data." That phrase is the listing's own description, and it told her two things: the plugin is a package of financial analysis skills, and those skills draw on data from Daloopa. The page carries an "Add to Claude" button, which opens in a new tab. Priya sent the link to her manager with the description quoted word for word.